**Update External Key and Validate External Key (Claude API)**

Update External Key and Validate External Key are Claude API Organization endpoints that act on one external key config, identified by `external_key_id`. Update External Key performs a partial update, so fields omitted from the request are left unchanged. Validate External Key validates the config against the customer's KMS (key management service).

```
POST /v1/organizations/external_keys/{external_key_id}
POST /v1/organizations/external_keys/{external_key_id}/validate
```